**The last step of my Agent Skill's workflow checks the result. What should I tell Claude to do if that check fails?**

Name the earlier step that it should go back to. A workflow can close with verification and route Claude to a specific point on failure. In a PDF form filling Skill, Step 2 creates the field mapping in `fields.json`, and the final step sends Claude there:

```markdown
**Step 5: Verify output**

Run: `python scripts/verify_output.py output.pdf`

If verification fails, return to Step 2.
```

Workflows without code can do this too. In a research synthesis Skill, Step 3 cross-references claims, and the final step checks that each claim cites the correct document. If the citations are incomplete, Claude returns to Step 3.